**Q: Easiest way to get `ca.crt` from my tunnel host into the Claude Console?**

The mcp-tunnels README calls printing and pasting the simplest path for a file this small. Print the CA certificate and paste it into the Console's certificate field:

```bash
cat <deployment-dir>/data/ca.crt   # default: ~/mcp-tunnel/data/ca.crt
```

To copy it as a file with `scp`, run the command from whichever machine can SSH to the other, because the README notes that `scp` can't relay between two remotes. If the stack runs in a remote homespace and you have run `coder config-ssh`, the host is `coder.<workspace>`:

```bash
scp coder.<workspace>:<deployment-dir>/data/ca.crt .
```

Alternatively, push from the host to your devbox, if the host can reach it:

```bash
scp <deployment-dir>/data/ca.crt <user>@<devbox-host>:~/
```